**Testing a new Claude Code release against our LLM gateway. Which errors should I look for?**

Watch for `400` errors that name a new field. New Claude Code releases add `anthropic-beta` header values and request body fields, and a gateway that hasn't kept up shows `400` responses in its log once developers update. The gateway should forward `anthropic-*` headers and request bodies verbatim. Run this test before you raise the version pin, so the release is checked before developers receive it. A test with no `400` errors doesn't cover everything, though: feature-flag defaults, model capability assumptions, and the default model and aliases can all change between versions without producing an error, so review those separately.